**MCP tunnel certificate requirements: who they apply to**

The certificate requirements of MCP tunnels on Claude Platform (research preview) are addressed to teams that issue certificates through their own PKI (public key infrastructure). Everyone else gets compliant certificates automatically from the setup component, which generates:

| Certificate | Key | Validity | SAN |
| --- | --- | --- | --- |
| CA | ECDSA P-256 | 5 years | n/a |
| Server | RSA 4096-bit | 90 days | wildcard |

SAN is the Subject Alternative Name.